The head of operations at a logistics firm asks how often a skilled attacker can fool the model itself, before any extra protection steps in. Anthropic reported figures for this on August 26, 2026, when Claude in Chrome became generally available. Its current prompt injection evaluation uses stronger attacks sourced by professional red-teamers. Among attacks that reached the model, 17.6% succeeded against Claude Opus 4.5 and 3.8% succeeded against Claude Opus 5, before any additional safeguards. Anthropic also tested the strongest safeguards available in November 2025: with probes, which scan incoming web content for likely injections, attacks against Opus 4.5 succeeded 16.7% of the time. Prompt injection here means malicious instructions hidden in web content that try to make the agent act against its user.